**Glossary: five values behind a Linked billing link**

These terms come up when a customer links a Claude organization to your app through Linked billing, part of the Claude Platform OAuth beta. All five relate to the pushed authorization request, the call from your back end to `auth.claude.com` that starts an approval.

**User profile ID.** The identifier of the record that stands for the customer in your organization, such as `uprof_01HV9Z`. In the Anthropic Python SDK, it is the `id` of the object returned by `client.user_profiles.create(name="Example Customer Inc.", external_user_details={"reference_id": "cust_2abc3def"})`. The request sends it as `user_profile_id`.

**Scope.** What the app asks the customer to approve. Linked billing uses `billing:attribution`. An app that also wants a refresh token sends `billing:attribution offline_access`, and it must have **Offline access** turned on. The way your back end bills decides whether a refresh token is needed.

**Client assertion.** A JWT from your identity provider that authenticates the app. It goes in `client_assertion`, next to `client_assertion_type` set to `urn:ietf:params:oauth:client-assertion-type:jwt-bearer`. The JWT rotates, so Python code can load it for each request with `Path(os.environ["CLIENT_ASSERTION_FILE"]).read_text().strip()`.

**PKCE code verifier.** A random secret that shows your back end began this approval. You keep it on the back end with the `state` value, and both are tied to the browser session and the customer's record. The pushed request carries a `code_challenge` derived from it: the verifier's SHA-256 digest in URL-safe base64, without the `=` padding. The request also sets `code_challenge_method` to `S256`.

**`request_uri`.** The value returned in the response and passed to the approval page with your `client_id`. It works one time and lasts 10 minutes. Each click of the link button needs a new pushed authorization request to obtain a new one.